**Is `reply_mode` safe to leave out of a Claude Tag channel resource?**

Yes. A channel's reply mode keeps its current value when `reply_mode` is absent from `anthropic_beta_claude_tag_slack_channel` in the Anthropic Terraform provider.

Don't extend that to the other settings. Terraform clears `enabled`, `instructions`, `model`, `environment_id` and `guest_policy` when they're missing from `settings`; the channel then inherits them, and the stored values can't be recovered. `reply_mode` isn't one of those five, which is why omitting it preserves what the channel already has. These rules cover the Claude Tag API's beta, which is available to Claude Enterprise organizations only.